**Which S3 permissions does Anthropic's media-erasure role get in a customer-held EFS bucket? I assume it can decrypt the files it deletes.**

It has no KMS permission in its policy. In the Amazon S3 Terraform setup file for a customer-held bucket with Enterprise Frontier Safeguards (EFS) on Claude Platform, the policy `anthropic-media-erasure` holds exactly two statements. `ListMediaVersions` allows `s3:ListBucketVersions` on the bucket when the requested prefix fits `media/*` or `safeguards-data/media/*`. `HardDeleteMediaVersions` allows `s3:DeleteObjectVersion` on objects under those same two prefixes. The policy therefore lets the role find media versions and remove them permanently, while granting neither `kms:Decrypt` nor any action on other prefixes such as `slab/`.